**Q: I found the `examples/run1-toml` folder in Anthropic's code-migration-kit-with-claude-code repo. Is that a demo I can run to see the kit in action?**

No. The `examples/run1-toml` folder in the GitHub repository anthropics/code-migration-kit-with-claude-code holds run artifacts, and its README says plainly that they are not runnable demos. They were preserved from the first dogfood run of the Claude Code Migration Kit, meaning the first time the kit was tried out on a migration by its own makers. The kit itself is a starter set of prompts, templates and scripts for running large-scale language migrations with Claude Code. Treat `run1-toml` as a record of what that first run left behind, something to read and inspect.